**RocketReach in the Claude marketplace**

RocketReach is a contact and company data service that appears as a connector in the Claude marketplace. Its listing carries the tagline "Verified work emails and phones from 700M+ contacts" and an Add to Claude button. With the connector, a user can look up verified work emails, phone numbers and company data without leaving the conversation with Claude.

The scale of the data comes from RocketReach's own description. The listing says the service searches 700M+ professional profiles and 60M companies. It names five kinds of work that this data powers: sales prospecting, lead generation, recruiting, enrichment and research. Enrichment here means starting from a list that a user already has and filling it out with RocketReach data.

The connector provides nine tools:

```
account
check_person_status
company_lookup
company_search
person_lookup
person_search
ping
profile_company_lookup
email_verify
```

The names echo the two halves of the database, people and companies. Three contain "person" (`check_person_status`, `person_lookup` and `person_search`) and three contain "company" (`company_lookup`, `company_search` and `profile_company_lookup`). The remaining three are `account`, `ping` and `email_verify`.

Anyone who wants to evaluate the service first is pointed to RocketReach's own website: the Claude marketplace listing says it can be tried for free at rocketreach.co.